**What changes on January 21, 2027 for Team and Enterprise**

January 21, 2027 is the date when a default changes for organizations on Team and Enterprise plans. From that day, the Claude Code feature that lets claude.ai connectors, added servers, and plugin servers supply skills along with their tools is on by default for those two plans. The feature being switched on is MCP skills, known in full as Skills over MCP.